Small typing errors in a collector address make the Claude for M365 add-in for Excel, PowerPoint, Word, or Outlook refuse it. Leaving `https://` off a host name and port causes the browser to treat the host name as the scheme, and only `https://` and `http://` are accepted. A missing `https://`, or a stray space following `https:`, can make the address lead to the add-in's own server, which is refused too. A space inside or right after the host name produces an invalid URL. Each of these checks applies to the OpenTelemetry setting `otlp_endpoint`.